**Q: Can someone paste a full example of a PDF document block for Claude with citations switched on? Python, please.**

Here is the whole block as a Python dictionary:

```python
{
    "type": "document",
    "source": {
        "type": "base64",
        "media_type": "application/pdf",
        "data": file_bytes,
    },
    "title": "earth.pdf",
    "citations": { "enabled": True }
}
```

The `source` object describes the PDF: its type is `base64`, its media type is `application/pdf`, and `data` holds the file content, here in a variable named `file_bytes`. The last two fields are the ones that enable citations, Claude's feature for showing where in a document it found its information. `title` sets the name that appears in citations, and `"citations": { "enabled": True }` has Claude track where it finds information.